Three checks stand between an incoming webhook delivery and the work queue in the claude-quickstarts demo that runs managed-agent sessions in Modal Sandboxes. The HTTP method has to be POST, the body is limited to 1 MiB, and the signature has to verify. Only then does the Anthropic SDK's poller drain the queue of the self-hosted environment:

```python
client.beta.environments.work.poller(drain=True, auto_stop=False)
```

The file that enforces this order is `modal_sandbox_webhook.py`, found in Anthropic's repository under `managed-agents/self-hosted-sandboxes/modal`.